A setting copied from a chat export module into a cloud session export module is the suspect when an events agency notices that long connector text still ends early. The developer reused the name `tool_result_max_chars`.

The Compliance API for Claude Enterprise uses different parameters and units for the two. In remote session transcripts, the `[Text from file ...]` entries that carry connector text kept in a file are each truncated to 10,000 bytes by default, and the control is `tool_result_max_bytes`:

```bash
curl --fail-with-body -sS -G \
  "https://api.anthropic.com/v1/compliance/apps/sessions/remote/cse_01WpQrStUvXyZaBcDeFgHjK6/messages" \
  -H "x-api-key: $ANTHROPIC_COMPLIANCE_ACCESS_KEY" \
  -H "anthropic-version: 2026-10-21" \
  --data-urlencode "tool_result_max_bytes=-1"
```

Passing `-1` returns more of each entry, up to the server maximum of about 1 MiB for each string. Chat messages count characters: their default is 10,000 characters, and `tool_result_max_chars` is the parameter there.